What should the code look like when a podcast-research agent trims its own transcript history and still has to respect the token limit it started with? The developer works in Python with the Anthropic SDK and `claude-opus-5-6`.

Task budgets handle this through the `remaining` field. A task budget is an advisory token allowance for an agentic loop, and the server cannot know what was spent in messages the client deleted. The client tracks that figure and subtracts it from `total`:

```python
# Tokens spent before compaction, tracked client-side
tokens_spent_so_far = 45000

output_config = {
    "effort": "high",
    "task_budget": {
        "type": "tokens",
        "total": 128000,
        "remaining": 128000 - tokens_spent_so_far,
    },
}
```

`tokens_spent_so_far` covers only messages removed from the history, never those still being sent. Pass `output_config` to `client.beta.messages.stream` with `betas=["task-budgets-2026-03-13"]`, since the feature is in beta on every platform that offers it.